**`mcp-app.html` and `src/mcp-app.ts` in an MCP App**

`mcp-app.html` and `src/mcp-app.ts` are the two files that form the user interface in the server-time example of MCP Apps, the Model Context Protocol extension for interactive UI applications. The HTML page holds the visible elements, here a time display and a button. The TypeScript module uses the `App` class to communicate with the host, meaning the MCP application that renders the UI. A module script tag in the page loads the TypeScript file:

```html
<!-- mcp-app.html -->
<body>
  <p>
    <strong>Server Time:</strong>
    <code id="server-time">Loading...</code>
  </p>
  <button id="get-time-btn">Get Server Time</button>
  <script type="module" src="/src/mcp-app.ts"></script>
</body>
```